**A colleague said we could serve our OpenTelemetry settings to Office agents from a "bootstrap endpoint." What is that, and what would it return?**

A bootstrap endpoint is a JSON endpoint that your organization hosts and that the Office agents add-in calls at startup. In a direct provider deployment (Amazon Bedrock, Google Vertex AI, or a gateway) on Microsoft Office, it can supply the custom OpenTelemetry collector by including two keys in its response body:

```
{
  "otlp_endpoint": "https://otel-collector.your-domain.com",
  "otlp_headers": "Authorization=Bearer <token>"
}
```

`otlp_endpoint` is the HTTPS base URL of the collector, to which the add-in appends `/v1/traces`. `otlp_headers` is optional and carries authentication headers. Values in the bootstrap response override any set through manifest parameters or Entra claims.